**Q: Can I restrict Claude's Microsoft 365 connector to one SharePoint site for my project? I assumed Sites.Selected would handle that.**

You can't. The Microsoft 365 connector doesn't support Sites.Selected, so there is no way to scope it to an allowlist of specific SharePoint sites, whether that list holds one site or several. When you connect a work or school account, the connector searches across all the SharePoint content that you already have permission to access, including team sites, communication sites, and document libraries. Your existing SharePoint permissions therefore set the boundary of the search, and you can't point a project at a single site.